A due diligence analyst opens a workbook and finds a column header reading 2,024, a typed-in total and a cell showing #DIV/0!. She wonders what a systematic review for such errors would include. The datapack-builder skill in the investment-banking plugin of Anthropic's financial-services GitHub repository, which builds standardized Excel data packs, gives Claude a list of data accuracy checks in Step 5.1.

Claude confirms that every number traces to where it came from, checking spot samples and citing documents, URLs or servers. All calculations must be formula-based with no hardcoded values, a rule the skill says ensures accuracy and allows dynamic updates. Subtotals and totals must be mathematically correct. Years must display without commas, as 2024 and not 2,024. No cell may show #REF!, #VALUE!, #DIV/0! or #N/A.